After moving from a C# service to a Go one, a developer at a parking-garage operator typed `McpServers` out of habit while connecting an agent to a gate-status server. The Go SDK spells that field differently.

The MCP connector in Claude Managed Agents (beta, header `managed-agents-2026-04-01`) declares Model Context Protocol (MCP) servers through fields whose spelling depends on the SDK:

| Field | Java and PHP | C# | Go |
| --- | --- | --- | --- |
| `mcp_servers` | `mcpServers` | `McpServers` | `MCPServers` |
| `mcp_server_name` | `mcpServerName` | `McpServerName` | `MCPServerName` |
| `url` | `url` | `Url` | `URL` |

Go capitalizes each acronym in full, while C# capitalizes only its first letter. In Go, the developer lists the gate server under `MCPServers`, puts its endpoint in `URL`, and points the toolset at it with `MCPServerName`, which must match the server's name.